Checking whether to compact (summarize) a conversation at the moment a user sends a message is a timing that the Claude Cookbook labels "NOT IDEAL!" Its Python recipe "Session memory compaction" demonstrates it anyway: `chat()` first tests `current_context_window_tokens >= context_limit`, and a true result triggers `compact()` on the history that precedes the incoming message. The threshold is 10000 tokens unless another value is passed. The class that behaves this way is `TraditionalCompactingChatSession`:

```python
class TraditionalCompactingChatSession:
    def __init__(self, system_message="You are a helpful assistant", context_limit: int = 10000):
```